The **List price** column of the **Spend by channel** table at `claude.ai/analytics/claude-tag` is what to watch when a promotional credit covers a Claude Tag pilot. In that situation, the per-channel usage breakdown on the usage page (`claude.ai/admin-settings/usage/claude-tag`) shows $0.00. Without such a credit, the usage page breakdown is the one to follow. Because no per-task cost guidance is published, the recommended approach is to pick a monthly spend limit that is comfortable for the first month, observe usage, and adjust.